**Apart from staffing cost, what was going wrong at home care agencies before they used Zingage?**

Anthropic's case study on Zingage, the Claude-powered home care platform, names three problems. No-call, no-shows often went undetected until a client's family phoned to ask where the caregiver was. Calls that clients made overnight went to voicemail and sat there until morning. On top of that, every interaction, schedule change, and incident had to be documented correctly in the electronic medical record (EMR) for audit readiness and fraud prevention, and this paperwork fell on staff who were already strained.